Verification of a Ping Identity SSO/SCIM email mismatch fix in a Claude Enterprise or Console organization starts with a sample of provisioned people: their emails in the provisioning log should match the format that single sign-on sends. Next, ask an affected person to clear browser cookies for claude.ai and log in through SSO. Confirm as well that nobody is creating free accounts. If SCIM shows updated emails yet someone still can't log in, look for rogue free orgs or ghost accounts (wrong-email seats), clear cookies and retry.